Whether a sibling session ran in the last 5 minutes changes what a chart-reading task costs on Claude Managed Agents. If one did, the new session's opening request gets the agent's shared system prompt and tools as a cache read. Without it, expect roughly $0.12 USD more per chart on Claude Fable 5.1, and roughly $0.03 USD more on Claude Opus 5 or Claude Opus 5.5. The cached, routine case is what Anthropic's per-chart prices for the Chartography benchmark assume. Those prices also omit sandbox time, worth less than 1% extra in the August 2026 runs.